**Claude Enterprise: SDK support for analytics, groups and spending caps?**

*We're a Claude Enterprise organization. Which admin features can we reach from the Anthropic SDKs?*

Current Anthropic SDK releases include endpoints for Claude Enterprise organizations under the Admin API's `client.beta.organization` namespace:

- `client.beta.organization.analytics` is the Claude Enterprise Analytics API.
- `client.beta.organization.rbac_groups` and `client.beta.organization.rbac_roles` cover role-based access control (RBAC) groups and roles.
- `client.beta.organization.spend_limits` covers spend limits, which are your spending caps.

A Claude Enterprise organization calls these with a scoped key that its primary owner creates in claude.ai with the matching scopes. An `sk-ant-admin` key is not the credential for them.